**Q: Does Claude Code have any tooling for creating or cleaning up `CLAUDE.md`, or is it all by hand?**

Three commands help with `CLAUDE.md`, the instructions file that Claude Code loads into every session:

* `/init` generates a starting version from your codebase. Treat the result as a draft, because the work from there is mostly removing lines.
* `/doctor` suggests cuts for anything Claude can already work out from the code.
* `/doctor prompt-audit` flags instructions that were written for older models, that point at files that no longer exist, or that contradict each other.

On a project with no file yet, begin with `/init` and trim, aiming for the recommended length of under 200 lines. On an older file that may have gone stale, the two `/doctor` commands show what to cut or fix.